A counselor on a campus staff is uneasy about how AI might affect students' mental health, while a colleague in facilities keeps raising sustainability questions. Neither knows where to bring these worries. Syracuse University built a place for such conversations during its Claude rollout, called Communities of Practice. These are open forums where any faculty or staff member can come and talk about cheating, mental health, sustainability or whatever concerns them about AI. According to Jeff Rubin, Syracuse's Senior Vice President and Chief Digital Officer, the forums include psychologists, education researchers and technologists. Their charge is twofold: to help the university create guidance and to inform the community. At Syracuse, the counselor and her colleague could both take their concerns to one of these forums.